`claude-opus-5` and `claude-sonnet-5` are distinct Claude API models, Claude Opus 5 and Claude Sonnet 5, and the phrases "opus 5" and "sonnet 5" refer to them specifically. A bare major version is not shorthand for the newest model in the family. The later releases have IDs of their own:

| Release | Opus | Sonnet |
|---|---|---|
| 5 | `claude-opus-5` | `claude-sonnet-5` |
| 5.5 | `claude-opus-5-5` | `claude-sonnet-5-5` |
| 5.6 | `claude-opus-5-6` | `claude-sonnet-5-6` |